Plugin dependencies that Claude Code installed automatically can end up orphaned, and version 2.1.121 supplied a way to clear them out. During an uninstall, adding `--prune` to `plugin uninstall` makes the operation cascade. As a standalone step, the orphaned dependencies are removed with the command `claude plugin prune`.

```bash
claude plugin uninstall --prune
```